**Deployment runbook: five environment variables for a Python Okta workload**

Before releasing a Python service that reaches the Claude API through Workload Identity Federation (WIF) with Okta, set the variables that the client reads. WIF exchanges an Okta-issued JWT for a short-lived Anthropic access token.

```python
import os
import anthropic
from anthropic import WorkloadIdentityCredentials

client = anthropic.Anthropic(
    credentials=WorkloadIdentityCredentials(
        identity_token_provider=fetch_okta_token,
        federation_rule_id=os.environ["ANTHROPIC_FEDERATION_RULE_ID"],
        organization_id=os.environ["ANTHROPIC_ORGANIZATION_ID"],
        service_account_id=os.environ["ANTHROPIC_SERVICE_ACCOUNT_ID"],
        workspace_id=os.environ.get("ANTHROPIC_WORKSPACE_ID"),
    ),
)

message = client.messages.create(
    model="claude-opus-5-6",
    max_tokens=1024,
    messages=[{"role": "user", "content": "Hello, Claude"}],
)
```

Here `fetch_okta_token` is the service's own function that posts to Okta and returns the token as a string. It is handed over uncalled.

**Step 1: set the Anthropic identifiers.** `ANTHROPIC_FEDERATION_RULE_ID`, `ANTHROPIC_ORGANIZATION_ID` and `ANTHROPIC_SERVICE_ACCOUNT_ID` are read with `os.environ[...]`. `ANTHROPIC_WORKSPACE_ID` is the one variable read with `os.environ.get(...)`.

**Step 2: set `OKTA_ISSUER`.** The token function reads it with `os.environ[...]` and appends `/v1/token` to form the Okta endpoint.

**Step 3: compare issuers.** Check the `issuer_url` on the federation issuer registered with Anthropic. It must include the `/oauth2/<auth-server-id>` path, as in `https://acme.okta.com/oauth2/aus1a2b3c4d5e6f7g8h9`. A mismatch here is the most common Okta-side reason for a failed exchange, and Okta's org authorization server is not usable at all.

**Step 4: confirm the exchange.** A successful exchange with Anthropic returns an `access_token` that begins with `sk-ant-oat01-` along with `expires_in`, measured in seconds. A failed one can surface as an opaque `401` `authentication_error` whose message reads `Authentication failed`. In that case, hold the release and look up the deny reason on the Claude Console's authentication history page.